# Code review: the request inside a tool search loop

**Code under review.** This is the per-turn API call from the Claude Cookbook recipe "Tool search with embeddings" (November 24, 2025), written with the Anthropic Python SDK. `TOOL_LIBRARY` holds the application's tool definitions, and `TOOL_SEARCH_DEFINITION` defines `tool_search`, the meta-tool that Claude calls to find other tools.

```python
MODEL = "claude-sonnet-5-5"

def run_tool_search_conversation(user_message: str, max_turns: int = 5) -> None:
    messages = [{"role": "user", "content": user_message}]
    for turn in range(max_turns):
        response = claude_client.messages.create(
            model=MODEL,
            max_tokens=1024,
            tools=TOOL_LIBRARY + [TOOL_SEARCH_DEFINITION],
            messages=messages,
            extra_headers={"anthropic-beta": "advanced-tool-use-2025-11-20"},
        )
        # response handling follows
```

**Comment on `extra_headers`.** Keep this line when adapting the code. The recipe flags the beta header `anthropic-beta: advanced-tool-use-2025-11-20` as important because it enables tool definitions in tool results, which is how discovered tools are handed back to Claude. It travels with every call, since it is an argument to `messages.create` inside the loop.

**Comment on `tools`.** The description and the code disagree here. According to the recipe's text, Claude starts with nothing but `tool_search`. The argument actually passed is the entire library with the search tool appended, and it is sent on each request, including the first. Anyone copying the sample should know that it doesn't match the stated starting condition.

**Comment on `model` and `max_tokens`.** Each turn uses `claude-sonnet-5-5`, kept in a constant so that it is easy to update, and sets `max_tokens` to 1024.

**Comment on the loop bound.** There is one request per iteration of `range(max_turns)`, so the default allows no more than 5 calls to Claude. A caller who wants a longer exchange passes a larger `max_turns`.